What happens to earlier reasoning when a system prompt shows up late? A developer of a budgeting helper on `claude-opus-5-6` is considering a "short answers" switch that adds a `system` prompt on the third request of a chat.

Adding it changes the content before existing thinking blocks, so they fail preserved thinking's prefix check on the Claude API. In a three-turn session that sends the beta header `thinking-binding-controls-2026-08-01` and sets `thinking.block_binding.prefix_mismatch_behavior` to `"drop_block"`, the first two responses have no `input_transformations` entries. The third lists both earlier blocks, printed here as type, path, and reason:

```text
thinking_dropped messages.1.content.0 prefix_binding_mismatch
thinking_dropped messages.3.content.0 prefix_binding_mismatch
```

There can be fewer entries, because `claude-opus-5-6` with adaptive thinking can skip thinking on a turn. With `"error"` in place of `"drop_block"`, the third request returns the 400 error saying the block is bound to a different conversation.